**Get Chat Project Usage (Claude API, beta organization analytics)**

Get Chat Project Usage is an endpoint in the "Apps" part of the Claude API's beta organization analytics reference. It is called with the HTTP method GET at this path:

```
GET /v1/organizations/analytics/apps/chat/projects
```

The endpoint returns activity broken down by project for a given day. Its results use cursor-based pagination, which means the response is delivered in pages and a cursor marks the position from which the next page is read.